**Q: My MCP server sits behind a load balancer, and `req.ip` ignores `X-Forwarded-For`. What should I configure?**

`req.ip` only honours the `X-Forwarded-For` header if `app.set('trust proxy', N)` is set. The abuse-protection reference in the `build-mcp-app` skill of Anthropic's `mcp-server-dev` plugin says to set `N` to the exact number of trusted hops, meaning the proxies in front of your app. Its examples are `1` behind a single load balancer and `2` behind Cloudflare followed by an origin load balancer. With one load balancer:

```ts
app.set('trust proxy', 1)
```

The reference also warns never to use `true` in production, since that value trusts every hop.